**Limiting a Claude Code subagent to particular MCP tools**

To give a Claude Code subagent only certain MCP tools, name each one in a comma-separated list in the subagent's configuration file when creating it. If the goal is instead for the subagent to have everything the main thread has, leave the list out entirely and the full set is inherited. Both outcomes are governed by one field, `tools`.